A data engineer is building a board where each step of a database migration appears as a card with a short heading, a longer body, and a label while it runs. She needs to know what her Python agent records when it adds a step.

In the Claude Agent SDK for Python, that is the `TaskCreate` tool. `subject` is the short title and `description` the detailed body. The optional `activeForm` is a present-tense label shown while the task is in progress, and the optional `metadata` dict holds arbitrary caller metadata.

```python
{
    "subject": "Copy orders",
    "description": "Copy orders rows and compare counts",
    "activeForm": "Copying orders",
}
```

The output's `task` object has the assigned `id`, the `subject`, and an optional saved `description`. From Claude Code v2.1.268, only Claude Opus 4.7, Claude Sonnet 4.6, Claude Haiku 4.5, and earlier models get this tool without opting in.